**I always assumed Anthropic pitches Claude Code strictly as a programmer's tool with no relevance to medicine. Am I right?**

That assumption is mistaken. On its page for the on-demand webinar "Claude Code for Healthcare: How Physicians Build with AI," Anthropic states: "The capabilities that make Claude Code effective for software development also map well to clinical and scientific workflows." This is Anthropic's own claim, and it names two areas beyond software development: clinical work and scientific work. The webinar illustrates the point with healthcare professionals, including Dr. Graham Walker and Dr. Michał Nedoszytko, who use Claude Code to build clinical applications without extensive coding backgrounds.